**Tag value cap per request**

The cap on tag values in a Usage and Cost Analytics API filter is 20, counted in total across the whole request. A request with more than that fails with a `400` error. To fix it, reduce the number of values that each request sends. The cap belongs to reports by project and project tag, a beta feature whose header is `analytics-usage-cost-2026-08-24`.